Some older on-premise and vertical business systems offer no external surface of any kind, so a search for a way to connect them can come up empty. This happens less often than it appears to, yet it does happen. The instruction for Claude is to tell the owner plainly and then present whatever options are left. Anthropic's small-business plugin covers this in its build-connector skill, where `discovery.md` titles the case "Genuinely nothing" and lists it fifth, as the final outcome of discovery.